A podcast-mastering agent occasionally writes episode 12's audio into episode 11's folder, and at other times can't find a variable that it exported a minute earlier.

Both symptoms come from the `bash` shell in a Claude Managed Agents cloud environment with async tools. All the scripts of a thread share that thread's shell. The working directory and environment variables can carry over from one call to the next, even between scripts, which explains the wrong folder. The shell can also restart at any time, which explains the missing variable. Instruct the agent to use full paths and set what it needs within each call.

Sharing has a timing effect too: a call can wait for the running one to end. Pushing an encode into the background isn't dependable, because such a process doesn't keep the session `running` and can stop when the sandbox gets no calls for a few minutes.